**Source categories in Brand Voice discovery**

Brand Voice is a Tribe AI plugin for Claude Cowork, published in the anthropics/knowledge-work-plugins GitHub repository. Its discover-brand skill searches a company's materials for evidence of brand voice, and its source-ranking reference places each discovered item in one of five categories, each with a trust weight.

| Category | Trust weight |
|---|---|
| AUTHORITATIVE | 1.0 (baseline) |
| OPERATIONAL | 0.8 |
| CONVERSATIONAL | 0.6 |
| CONTEXTUAL | 0.3 |
| STALE | 0.1 |

AUTHORITATIVE material is official, approved brand documentation and holds the highest trust. Published style guides and brand books qualify. Other signs are C-suite or marketing leadership authorship or approval, a home in an official "Brand" folder or Confluence space, version numbers or approval dates, and other documents calling it "the brand guide".

OPERATIONAL material is the brand applied in practice, showing how guidelines appear in real content: templates teams actively use, sales playbooks with messaging guidance, email sequences with an established tone, and presentation templates with brand messaging.

CONVERSATIONAL material carries implicit voice from actual communications. Sales call transcripts (especially successful ones), meeting notes with customer-facing language, internal positioning discussions and Slack threads on brand decisions belong here. They are valuable for patterns but not prescriptive.

CONTEXTUAL material informs the brand without defining it directly, as with design files lacking explicit brand guidelines, competitor analyses, industry reports and product documentation.

STALE material is outdated content superseded by newer versions: an older version when a newer one exists, pre-rebrand materials after a rebrand, documents explicitly marked deprecated, or content more than 2 years old without updates. It is flagged for review and not relied on.